**How does Anthropic know that a given Cloud KMS key belongs to my organization and not someone else's?**

A label on the key makes the link. For Claude customer-managed encryption keys (CMEK), the Google Cloud KMS key carries this label:

```text
anthropic-org-<ORGANIZATION_UUID>=true
```

The label's key is `anthropic-org-<ORGANIZATION_UUID>` and its value is `true`. Replace the placeholder with your Anthropic organization ID, written in lowercase and without the `org_` prefix. You can copy the ID from the Organization page in Claude Console settings, or in claude.ai from the **Organization and access** page under **Organization settings**. Verification in Claude fails unless the key has this label.